**One day, one viewing, control over CAs**

One day of validity by default (7 days if chosen under **Expires in**), a single chance to copy it, and the power to add or revoke a certificate authority (CA) on a Claude Enterprise MCP tunnel: these describe one credential. The stack's setup component presents it to the beta tunnel certificate API to register the CA behind the server certificate of `mcp-proxy`, the stack's proxy, so that the tunnel trusts it. This credential is the setup token.